# How to Fetch and Then Remove a Skill Version with the Claude Platform's Beta Skills API

This procedure uses the version endpoints of the beta Skills API on the Claude platform to find one version of a skill, save its content and delete it. In the paths below, `{skill_id}` stands for the skill and `{version}` stands for the version in question.

**Step 1: See which versions exist.** The List Skill Versions operation lists the versions of a skill. It takes the skill's identifier in the path and no version.

```
GET /v1/skills/{skill_id}/versions
```

**Step 2: Save the content.** Download Skill Version Content returns a version's content as a zip archive. Its path is the single-version path with `/content` added at the end.

```
GET /v1/skills/{skill_id}/versions/{version}/content
```

**Step 3: Delete the version.** Delete Skill Version uses the `DELETE` method on the single-version path, without the `/content` suffix.

```
DELETE /v1/skills/{skill_id}/versions/{version}
```

The first two steps are `GET` requests, and only the third uses `DELETE`. Steps 2 and 3 both need two values in the path, the skill and the version, whereas step 1 needs only the skill. All three calls belong to the beta Skill Versions API.